**Q: Our Linux machines mount `/home` through autofs. Does Claude Code handle that at start-up, or do I have to configure something?**

For `/home`, Claude Code 2.1.323 (November 12, 2026) improved start-up on Linux: when `/home` is an autofs map, Claude Code no longer looks up files in `/home` itself. Configuration comes in when the map root sits deeper than one folder below `/`. For such a root, set the environment variable `CLAUDE_CODE_AUTOMOUNT_ROOTS`. Since `/home` is exactly one folder below `/`, your layout is the case that the improvement addressed directly.